`/sonarqube:integrate` is the setup command of SonarSource's SonarQube plugin for Claude. The user runs it once the plugin has been installed:

```
/sonarqube:integrate
```

It walks through three parts of setup: installing the SonarQube CLI (the command-line tool), authentication, and wiring up the plugin's MCP Server and hooks. A SonarQube instance (Server, Cloud or Community Build) is a prerequisite for the plugin.